Lifting the spending limit from a scheduled deployment in Claude Managed Agents (beta) is not a permanent decision. A deployment can receive a new budget after its old one is removed, which is where it differs from a session. To clear the cap, send a null value for the field. On the CLI that is `--budget null`; Java uses `.budget(Optional.empty())`, C# uses `Budget = null`, Ruby uses `budget: nil`, TypeScript uses `budget: null`, and Python uses `budget=None`. In a JSON request body, the form is `"budget": null`.